**For a `SplitScore` in hillclimb state v2, is a bare number enough, or do I need confidence bounds too?**

An object with just `score` is enough, since the other four fields are optional: `ci_lo` and `ci_hi` for the confidence interval, the count `n`, and `significant`.

```json
{ "score": 0.74, "ci_lo": 0.66, "ci_hi": 0.82, "n": 120, "significant": false }
```

Of these, `significant` changes how the score looks. It is a boolean judged against the baseline variant. Setting it to `false`, as in the example above, makes the hillclimb report display the score in grey with a "within noise" badge.